**If the ledger data doesn't explain a variance, I assume the variance-commentary skill has Claude fill in its most plausible guess so the table isn't left incomplete?**

That assumption is mistaken. The variance-commentary skill in the month-end-closer plugin of Anthropic's anthropics/financial-services repository tells Claude not to invent a driver, the one-sentence explanation of why a line moved. Claude is first directed to examine the activity behind the line through the internal-gl MCP, such as the journal-source breakdown, vendor mix, headcount delta, or volume × rate. When the driver isn't clear from that data, the instruction is to write this exact text:

```
driver unclear — flag for controller
```

The wording marks the variance as unexplained and refers it to the controller.